Anthropic's sample autonomy-and-safety prompt for Claude Opus 4.6 tells the model to ask the user before risky actions, and it groups its examples of those actions into three categories:

```text
Examples of actions that warrant confirmation:
- Destructive operations: deleting files or branches, dropping database tables, rm -rf
- Hard to reverse operations: git push --force, git reset --hard, amending published commits
- Operations visible to others: pushing code, commenting on PRs/issues, sending
messages, modifying shared infrastructure
```